When responses under adaptive thinking (`thinking: {"type": "adaptive"}`) involve more thinking than a job needs, or less, the fix in the Claude Messages API is a named level and not a token count. For less thinking, move toward `low`. For more, move up through `medium` and `high` to `xhigh` and `max`, keeping in mind that the top two levels are supported only on certain models. The level goes into the request as the `effort` parameter inside `output_config`, for example `output_config: {"effort": "medium"}`.